Visibility in the console of a self-hosted Claude Managed Agents server is set by role, exactly as in the API. Administrators see everything. With the `developer` or `user` role, you see every environment, but only those agents, sessions, vaults, memory stores, and skills that you created under your own sign-in. Agents and sessions created with the server API key, the quickstart's included, appear to administrators only. To open another session, such as one started through the API, use **Sessions** in the sidebar.